`target` is a field of `summary.json`, the optional file that describes one variant in a Claude app eval built with `/claude-api build-eval`. It accepts one of four values: `"system_prompt"`, `"skill"`, `"tools"` or `"code"`. Three other keys sit beside it: `description`, `label` and `suspicious`. The shape of the file, with the alternatives for `target` separated by bars, is:

```
{"description", "label", "target": "system_prompt"|"skill"|"tools"|"code", "suspicious"}
```